**Where `progressToken` sits in an MCP progress notification**

`progressToken`, the value a client chose when asking for progress updates, comes back in each progress notification of the Model Context Protocol (MCP), version 2026-07-28. In the notification it is placed directly in `params`, not inside `_meta`:

```json
{
  "jsonrpc": "2.0",
  "method": "notifications/progress",
  "params": {
    "progressToken": "abc123",
    "progress": 50,
    "total": 100,
    "message": "Reticulating splines..."
  }
}
```

Here the server reports progress of 50 against a total of 100 for the request identified by the token `abc123`.